During matches, a sports app posts quick play-by-play recaps from Claude Fable 5.2 and resends failed calls to Claude Opus 4.8 with the same request body. Since the team asked for faster output, every resend has returned an error.

The culprit is `speed: "fast"`, the setting for fast mode. Claude Fable 5.2 supports fast mode in Messages API requests. It is opt-in: requests that set it can run in fast mode at fast mode prices, and requests without it need no change. Claude Opus 4.8 has no fast mode and answers `speed: "fast"` with an error.

The retry code must leave `speed` out of anything sent to `claude-opus-4-8`. For `claude-fable-5-2`, the team removes `speed` if it doesn't want fast mode, or keeps it and re-baselines cost, checking what to send on its platform. An agent in Claude Managed Agents should have `speed: "fast"` removed.